**Q: I want my CLAUDE.md to show Claude how the repo is organized and point out a few files that matter most. How do the claude-md-improver templates handle that?**

They use two separate sections. In the templates of the claude-md-improver skill, which ships in the claude-md-management plugin in Anthropic's claude-plugins-official repository, the Architecture section describes the project structure so that Claude understands where things live. It takes the form of a directory tree with a purpose comment beside each directory:

```
<root>/
  <dir>/    # <purpose>
  <dir>/    # <purpose>
  <dir>/    # <purpose>
```

The Key Files section lists important files that Claude should know about, each path followed by its purpose:

```markdown
## Key Files

- `<path>` - <purpose>
- `<path>` - <purpose>
```

Directories go in Architecture, and the individual files you want to single out go in Key Files.